`/apollo:sequence-load`, a user-invocable skill in the Apollo plugin for Claude Code and Cowork, takes targeting criteria plus the name of an Apollo.io outreach sequence as its argument. Two of its sample commands show the pattern:

```
/apollo:sequence-load add 20 VP Sales at SaaS companies to my "Q1 Outbound" sequence
/apollo:sequence-load SDR managers at fintech startups → Cold Outreach v2
```

A special form, `/apollo:sequence-load list sequences`, skips the step that parses the input and shows all available sequences.